A lawyer preparing for a call with outside counsel can get a tailored list of questions to ask, decisions to get and updates to extract by stating that purpose when requesting a matter briefing. A request that names no purpose yields a briefing without this part. In Anthropic's claude-for-legal repository, that optional part is the "For the conversation" section of the `matter-briefing` skill in the litigation-legal plugin.